To dodge 429 errors, a news-tagging pipeline alternates Claude API calls between Claude Sonnet 5.6 and Claude Sonnet 5.5. The errors continue, because those two models share one row of rate limits. Models in a row share requests per minute (RPM), input tokens per minute (ITPM), and output tokens per minute (OTPM), including any limit increase or workspace rate limit.

The shared rows are:

- Claude Fable 5.1 and Fable 5
- Claude Opus 5.6 and Opus 5.5
- Claude Sonnet 5.6 and Sonnet 5.5
- Claude Opus 4.x: Opus 4.8, 4.7, 4.6, and 4.5 (deprecated on the Claude API)

Claude Fable 5.2, Opus 5, Sonnet 5, Sonnet 4.6, Haiku 5.5, and Haiku 4.5 each have a row to themselves. Splitting between Sonnet 5.6 and Sonnet 5 would draw on two separate sets of limits.